**Q: Am I right that passwords and card numbers are among the things masked from agents in the Zoom plugin's co-browsing setup?**

Yes. The customer support co-browsing guide in the partner-built Zoom plugin, part of the `anthropics/knowledge-work-plugins` repository, lists what its privacy masking hides from the support agent during a Zoom Cobrowse session. The list names Social Security numbers, credit card numbers, bank account numbers, passwords, and any field that has the `.pii-mask` class. The guide's sample customer form applies that class to two inputs:

```html
<input name="ssn" class="pii-mask" placeholder="SSN">
<input name="account" class="pii-mask" placeholder="Account Number">
```

If an agent does see sensitive data, the guide's advice is to verify that `.pii-mask` is applied to the sensitive fields.